At a small bookkeeping firm, a desktop agent asks permission before typing but clicks freely. The developer tries to refine the approval function so that it stops only on the "Pay" button, and finds that it has no button label to inspect.

This is a limit of `confirm`, the callback asked before each call in the Anthropic TypeScript SDK's beta computer toolset (`computer_toolset_20260801`). It sees the tool and its input, such as `left_click` with `{ coordinate: [640, 360] }`, and not what the click does on the screen. If the desktop has applications that can send, pay or delete, a person should approve clicks too. The developer stops returning `true` automatically for click tools such as `left_click`, `double_click` and `right_click`, and routes them to the bookkeeper. The prompt shows the tool and its input with invisible characters escaped, and only `true` lets the click run.